`ServerName:tool_name` is the form an MCP tool reference takes in an Agent Skill's instructions. Enterprise vetting lists these MCP server references among its High-concern risk indicators. The reason for the rating is reach: a Skill that references MCP tools extends access beyond the Skill itself, so reviewers should look for this pattern before approving deployment.